When the question is which tests are missing from a pull request and which of those matter most, a prompt such as "Check if the tests cover all edge cases" calls up the test analyzer in the PR Review Toolkit plugin. The agent that identifies coverage gaps and orders absent tests by their impact is named PR Test Analyzer.